`client.Files.Download` is an example of a binary-response method in the Anthropic C# SDK. It takes a `FileDownloadParams` object, found in the `Anthropic.Models.Files` namespace, whose `FileID` property identifies the file. Awaiting the call gives an `HttpResponse`, the type that the SDK uses for Claude API responses that shouldn't necessarily be parsed, such as data that is not JSON.

```csharp
using System;
using Anthropic;
using Anthropic.Models.Files;

AnthropicClient client = new();

FileDownloadParams parameters = new() { FileID = "file_id" };

var response = await client.Files.Download(parameters);

Console.WriteLine(response);
```